Matt Pocock's Skills, a plugin in the Claude marketplace, presents itself as an alternative to "vibe coding". According to its listing, the skills enforce five structured practices. Grilling sessions stress-test a developer's thinking before any code is written. Test-driven development runs in red-green-refactor loops. Code review is dual-axis, covering standards and spec compliance. Domain modeling builds a shared vocabulary. Spec/ticket generation converts conversations into actionable work items.